**Can Bedrock do the fallback for me on the server, or do I have to write that myself for Claude?**

You handle it on the client side. Server-side fallback, which is configured with the `fallbacks` parameter, is not supported on Amazon Bedrock's `bedrock-runtime` endpoint (the `InvokeModel` and `Converse` APIs). Leave `fallbacks` out of requests to that endpoint and use the client-side fallback pattern instead, where the fallback is handled in your application's client rather than by the server. If one codebase serves several platforms, make sure the Bedrock path follows the client-side pattern and doesn't depend on `fallbacks`.